**Questions product teams ask about coding agents built on Claude Opus 4.8**

*Our chat-style coding tool spends more tokens than our background agent on similar work. Is that expected?*

Yes. A background agent is autonomous and asynchronous: it receives one user turn and then works alone. A chat-style tool is interactive and synchronous, with many user turns. Claude Opus 4.8 tends to consume more tokens in the second arrangement, mainly because it does more reasoning each time the user has spoken.

*Is that reasoning wasted?*

Not necessarily. Over a long interactive session it can help Claude Opus 4.8 stay coherent, follow instructions, and write better code. The price is higher token usage.

*What should we change to get strong results and efficient token use together?*

Make three changes. Set the effort parameter, which trades capability against speed and cost, to `xhigh` or `high`. Build autonomous features such as an auto mode. Cut the number of times your users have to step in.

*If users step in less, how does the model learn what they want?*

It learns from the opening message. The first human turn should state the task, the intent behind it, and the constraints that apply, clearly and accurately. Claude Opus 4.8 is more autonomous than prior models, so a complete brief lets it use that autonomy and keeps the extra tokens that follow user turns to a minimum.

*Can users start vague and clarify as they go?*

They can, but it tends to cost them. An ambiguous or underspecified request that is filled in gradually across several turns tends to be less token-efficient with Claude Opus 4.8 than the same task described well at the start, and it sometimes performs worse too.